The Notra plugin for Claude, which tracks AI search visibility, lists a group of tools with `geo` in their names. Three create things, one approves a content brief, and three delete things:

```
create_geo_prompt
create_geo_scan
create_geo_sequence
approve_geo_content_brief
delete_geo_prompt
delete_geo_sequence
delete_geo_competitor
```

All of these appear among the tools on Notra's Claude Marketplace listing.